Suppose a subagent took a long time, and the events you are watching show only that it began, asked for a tool permission and finished. You are reading the condensed view of a Claude Managed Agents (beta) session: the stream at `/v1/sessions/{session_id}/events/stream`, known as the primary thread. It summarizes every thread and does not carry a subagent's full activity. For the steps in between, open that agent's session thread.